**Q: Is the clock time in our system prompt a "deliberate" edit? Somebody did write it on purpose. We're checking why Claude Fable 5.2 loses earlier reasoning.**

Probably not. Claude Fable 5.2 has preserved thinking: a replayed `thinking` block stays valid only while the system prompt, tools and earlier messages match what produced it. When you audit the edits that break that match, sort them by what the product needs. A timestamp nobody needed in the system prompt is a typical accidental edit, and so is a plugin landing inline on request 2. Typical deliberate edits are a compaction the product relies on and a user-invoked reset that starts a new conversation. Accidental edits get removed. Deliberate ones move to an append-only form or, if none exists yet, are measured and decided on.